If Country or Currency is missing from the business context, the tax-season-organizer skill in Anthropic's small-business plugin can fill the gap from Xero. In quarterly mode, before pulling the profit and loss report, Claude is instructed to make one read that supplies both values and also reveals which base currency the report uses. According to the skill's Connector Query Guide, the tool for that read is `get_organisation_info`.